The ID of a deleted Claude project shows up twice, with always the same value, in the response that Anthropic's Compliance API sends for `DELETE /v1/compliance/apps/projects/{project_id}` (Delete project). Only one of the two fields is the one to use: `claude_project_id`. The duplicate, named `id`, is deprecated in favor of it.